**Custom chunking with added context in a Bedrock Knowledge Base**

Developers who want context added to their documents in an Amazon Bedrock Knowledge Base can deploy a Lambda function and then choose it as the custom chunking option while configuring the knowledge base. Deployment comes first, since the option depends on it. AWS supplied code for such a function to ease the use of Contextual Retrieval on Bedrock. The Claude Cookbook's contextual retrieval guide of September 13, 2024 places that code in `contextual-rag-lambda-function`, with `lambda_function.py` containing the main logic.